**Checklist: removing someone from a Claude Team or Enterprise organization**

**Before the removal**

- If you want a record of the team as it stands, export it. An Admin or above clicks "Export CSV" at the top of the Members section in organization settings, and a CSV file downloads with details such as each current member's name, email address, role and seat type. The file also helps with membership audits and with reconciling seat usage.
- If you are an Owner or Primary Owner and you are the one leaving, ask another Owner or Primary Owner to remove you. People in these roles cannot remove themselves.
- On a Team plan, remove people before cancelling the subscription. After cancellation, the removal option in Organization settings > Members is no longer available.

**The removal**

1. Go to Organization settings > Members.
2. Click the menu button to the right of the member.
3. Select "Remove from team."

Enterprise organizations that use SCIM provisioning, the directory sync that provisions members from an Identity Provider, have an automatic route. Removing the person from the Identity Provider removes them from Claude. SCIM is available on the Enterprise plan only.

**After the removal**

- The person loses access to the organization immediately.
- Their seat can be assigned to another user.
- The plan keeps the same total number of seats, because removal does not reduce it automatically.
- Re-adding the person later with the same email address keeps their account history.